**What does the agent actually get told after each grading round in a Claude Managed Agents outcome?**

It receives the grader's explanation. In an outcome (beta), the grader is the automatically provisioned evaluator that compares the agent's artifact with your rubric, a markdown document of criteria. The explanation takes one of two forms. It either summarizes which criteria passed and which failed, or it confirms that the artifact satisfies the rubric.

Take a rubric with one line requiring five years of projected revenue and another requiring a single .xlsx file. A summary could show the first as passed and the second as failed. That feedback is handed to the agent for its next iteration.